Many family-run moving companies that try an inventory-list generator have a Claude account but have never set up anything for API use. The developer fears they will hit a dead end when asked to pay for their own usage.

Linked billing, in beta on the Claude API, bills an app's usage to a customer's Claude organization, and its approval page handles this case. When the signed-in account belongs to no Claude Platform organization, the page offers **Set up Claude Platform**. That option opens the Claude Console, where the person creates an organization, and then returns to the approval.

Creating the organization isn't enough for requests to work. Until it has billing set up, requests billed to it get `user_profile_not_billable`. The app can respond to that error by asking the mover to finish billing setup.